Async tools address a blocking problem in agents built on the Claude Messages API. With ordinary tool results, a coding agent on a model such as Claude Opus 5.5 that has started a long test run can neither answer a user's quick question nor do other work before the tests end. Results from quicker tools called at the same time are held back as well. With async tools (stable, select models only), the application answers the slow call at once and sends the outcome when it's ready.